# Questions and Answers on Agreeing to the Official MCP Registry Terms of Service

The official MCP Registry is the centralized repository of community-developed Model Context Protocol (MCP) servers, currently in preview. These answers concern the agreement between the Registry and the people who use it.

**Which jurisdiction's law applies?**
The laws of the State of California govern the Terms, whose effective date is 2025-09-02.

**Do the Terms apply only to people who publish servers?**
No. They govern access to and use of the Registry in general. That includes submitting or publishing MCP servers, references to servers, and data about servers or their developers, known as "Registry Data."

**Who is bound when an engineer uses the Registry on an employer's behalf?**
The employer is bound. A person acting for an entity accepts the Terms for that entity and warrants that they have the authority to bind it. Every reference to "you" then points to the entity.

**Can the Terms change after acceptance?**
Yes. All or part of them may be modified, for instance to reflect changes in the law or in the Model Context Protocol. Notice appears on the website or a successor location.

**How does a user accept or decline modified Terms?**
Continued access or use constitutes acceptance. A user who does not agree should discontinue access to and use of the Registry.

**Is feedback required, and what happens to it?**
Nobody has to provide feedback or suggestions. When someone does offer them, about either the Registry or the Model Context Protocol, the operators and anyone they allow may use that information with no obligation to the person who gave it.